Building a routing workflow with the Claude API begins with defining categories. A routing workflow classifies each user request and passes it to specialized handling, so the developer first lists the types of content or requests that the application needs to deal with. A video script generator, for example, might list genres such as Educational, Comedy and Reviews. Each category on the list then receives its own specialized prompt template.